Fallback credit's platform coverage is beta everywhere it is offered: the Claude API, Claude Platform on AWS, Microsoft Foundry, Amazon Bedrock, Amazon Bedrock (bedrock-runtime), Claude Models on Google Cloud (Anthropic managed) and Claude Models on Google Cloud (Google managed). The feature (header `fallback-credit-2026-07-01`) bills a retry on another model at cache read prices when the retry sends a refusal's token. On both Amazon Bedrock options and on the Google managed offering there are no workspaces, so the token is bound to the caller identity.